Ten skills and eight Model Context Protocol (MCP) servers make up the example that Anthropic chose on April 22, 2026 to show how the two can be bundled in one plugin. Snowflake, Databricks, BigQuery and Hex are among the apps those servers cover. MCP servers provide access to external tools and data, and skills provide the procedures for using them. The bundle in question is Anthropic's data plugin for Cowork.